**Q: If an MCP request's header says one tool and the JSON body says another, which one should my server trust?**

Neither. It has to refuse the request. SEP-2243, the Model Context Protocol (MCP) proposal created on 2026-02-04 for the Streamable HTTP transport, says servers that process the request body MUST reject requests whose header values differ from the values in the body. If `Mcp-Name` does not equal `params.name` on a `tools/call`, or `Mcp-Method` does not equal `method`, the request is rejected.

The obligation reaches beyond the MCP server. Any network intermediary that processes the message body has to apply the same check. SEP-2243 is Final, and later protocol changes appear only in the current MCP specification and its changelog.